**Q: I have an NPS export, a CSV of support tickets, some sales call snippets, and six interview transcripts scattered around my laptop. How do I hand all that to Claude Cowork, and where does the result end up?**

Drag the files into one folder on your machine, then point Claude at that folder as its working folder. A folder named `Product / voc-q2` might hold `nps-verbatims-q2.csv`, `zendesk-export-feedback.csv`, `sales-call-snippets.md`, and the interview `.docx` files. Claude reads the sources from there. It also writes the finished Voice of Customer brief, the one-page summary of feedback themes, back to that same folder.